When a 400 error involves a returned thinking block on Claude Sonnet 5.5, account standing isn't the explanation. One cause to look for is an edit to what preceded the block: `system`, `tools`, or a prior message. Such an edit fails the prefix check, and `prefix_mismatch_behavior` selects between the error and dropping the failing blocks. Reasoning produced by another account that has lost good standing is handled without failing anything: the Claude API can discard it under the good-standing rule, and the model answers anyway.